Before each term, the maintainers of a school timetable web app want their coding assistant to look over the login code. A Go job has already started a conversation with the assistant, and it now has to deliver one sentence of instruction.

In Claude Managed Agents, that conversation is a session, and the instruction goes to it as a user message event. The full call in the Anthropic Go SDK, under the `Beta` namespace, takes the context, the session ID and a params struct:

```go
_, err = client.Beta.Sessions.Events.Send(ctx, session.ID, anthropic.BetaSessionEventSendParams{
    Events: []anthropic.BetaManagedAgentsEventParamsUnion{{
        OfUserMessage: &anthropic.BetaManagedAgentsUserMessageEventParams{
            Content: []anthropic.BetaManagedAgentsUserMessageEventParamsContentUnion{{
                OfText: &anthropic.BetaManagedAgentsTextBlockParam{
                    Text: "Review the auth module",
                },
            }},
        },
    }},
})
if err != nil {
    panic(err)
}
```

The job discards the first return value and checks `err`. If it also reads the session's event stream, it opens that stream before this send, because the stream omits earlier events.